`keep`, on the `clear_tool_uses_20250919` strategy, defines how many recent tool use/result pairs survive a round of clearing. This strategy, called tool result clearing, is part of context editing in the Claude API (beta, header `context-management-2025-06-27`). Left unset, `keep` is 3 tool uses. The API removes the oldest tool interactions first, so the pairs that remain are the latest ones. The Python edit below raises the number to 5:

```python
{
    "type": "clear_tool_uses_20250919",
    "keep": {"type": "tool_uses", "value": 5},
}
```